**Where OpenTelemetry tracing works on Claude Platform**

OpenTelemetry (OTel) is a vendor-neutral standard that most observability platforms support. It records work as traces and spans: a trace is the full record of one request through a system, and a span is one step in that trace, such as a model request or a tool use. The Claude API and the Anthropic SDK can produce these traces for Messages API requests, tool uses and Managed Agents sessions.

Availability has three dimensions: the model, the API and the platform. The model is the simple one. OpenTelemetry is available on every Claude model, so picking one model over another never decides whether a request can be traced.

The API and the platform have to be read together. Tracing of the Messages API has the widest reach, with all seven platforms offering it: the Claude API, Claude Platform on AWS, Claude Models on Google Cloud (Anthropic managed), Claude Models on Google Cloud (Google managed), Amazon Bedrock, Amazon Bedrock (bedrock-runtime) and Microsoft Foundry.

Managed Agents tracing is narrower. It is listed as available on three of those seven: the Claude API, Claude Platform on AWS and Claude Models on Google Cloud (Anthropic managed). The Claude API is a typical member of this group. An application there can trace both its Messages API requests and its Managed Agents sessions, and both are available on all models.